**Q: I use Claude Pro nearly every day and recently did an Anthropic Interviewer study. Do they connect what I said to how I use Claude?**

They may, through summaries of your usage. For sessions of this research survey tool completed on or after March 23, 2026, Anthropic may combine your interview responses with aggregated, privacy-preserving summaries of your Claude usage data. The goal is to understand better how the perspectives people share relate to the ways people use Claude. Automated techniques carry out the analysis by grouping related responses together. These terms are not specific to Claude Pro, since Anthropic Interviewer also runs on the Claude Free and Max plans.